Cyera's privacy and GRC (governance, risk and compliance) analyst has a Claude agent that keeps his published content current, according to Joe Tustin, Cyera's Principal Technologist for Applied AI. Whenever the analyst posts something new, the agent scans everything previously posted in that domain, calls out what is now outdated, opens tickets and assigns them to him to fix. Tustin said work the analyst might have done once a month now runs automatically every week.